A product manager at a freelancer marketplace, Lena is designing the sign-up checks for new members. Some applicants should follow a different path depending on earlier results, and her own system needs to hear about the outcome. The Didit plugin in the Claude marketplace addresses both needs. According to its listing, the Didit MCP server, which connects Claude to Didit's tools over natural language, lets users build verification workflows with conditional branching and webhooks. Conditional branching sends a workflow down different paths depending on a condition, and a webhook is a call that notifies another system of an event. The listing also says users can create and manage verification sessions, so Lena can handle both sessions and workflows through Claude.